Knowing who a piece is for, what it must satisfy and which points it has to make gives Claude the context it needs to help with the text. Spelling these out fully in the Claude apps reduces follow-up messages, which matters because each Claude plan allows a different number of messages. Anthropic's best practice for writing assistance is therefore a comprehensive outline of requirements, target audience and key points.